"AI upgrade automation" is an item in Anthropic's article "Preparing your security program for AI-accelerated offense." It covers three capabilities that Anthropic attributes to frontier models. They are increasingly capable of generating patches to include alongside vulnerability reports. When a report is clear and thorough, perhaps including a proof-of-concept, the model can directly test the patch to confirm that the exploit path is closed. The model can also automate accepting an upstream patch, validating that the upgrade doesn't break tests or internal systems.